Some Salesforce connected apps require specific scopes, and an admin connecting such an app to Claude Tag needs a place to enter them. Opening the **Advanced** tab of the Salesforce connect form shows that place, the optional **Scopes** field. When the app has no such requirement, nothing should be typed into it, and the connector can be saved with the field left blank.